`pathPrefixes` in Java and PHP, `PathPrefixes` in C# and Go, and `path_prefixes` in the other SDKs all name the field that lists the paths a Claude Tag Bundle credential applies to. The Claude Tag API (beta, Claude Enterprise organizations only) leaves that field unfilled whenever the credential is read-only. JSON responses carry `null`, Python and Rust show `None`, Ruby and Go show `nil`, and Java shows `Optional.empty()`. The value says nothing about which paths the credential matches, so open the credential in claude.ai to see them.